**One config value for Claude Sonnet 5.6 across clouds?**

*I'm deploying to several clouds and plan to hardcode a single model string. The ID is the same everywhere, right?*

Almost, but Amazon Bedrock needs its own value. Five of the six platforms that offer Claude Sonnet 5.6 share one model ID:

```text
claude-sonnet-5-6
```

Those five are the Claude API, Microsoft Foundry, Claude Platform on AWS, Claude Models on Google Cloud (Google managed), and Claude Models on Google Cloud (Anthropic managed).

On Amazon Bedrock (bedrock-runtime), the ID carries a prefix:

```text
global.anthropic.claude-sonnet-5-6
```

Watch the two AWS options in particular. Claude Platform on AWS takes the short ID, while Amazon Bedrock takes the prefixed one, so set the value per platform.